# Code review: listing vault credentials on Claude Platform on AWS

The change under review was a shell script meant to list a vault's credentials, archived ones included, through the beta List Credentials endpoint on Claude Platform on AWS. The draft read:

```bash
curl https://aws-external-anthropic.$AWS_REGION.api.aws/v1/vaults/$VAULT_ID/credentials \
    -H "Authorization: Bearer $ANTHROPIC_API_KEY"
```

**Authentication.** The host is right, but the bearer header was copied from the direct Claude API call. The AWS form signs the request with SigV4, the AWS request-signing scheme. In curl that means `--aws-sigv4` plus `--user` holding the access key ID and secret, along with the session token in `x-amz-security-token`.

**Headers.** List Credentials accepts `anthropic-version` (a string), `anthropic-beta` (an array of beta names) and `anthropic-workspace-id` (a string). All three are optional on the endpoint, and Anthropic's AWS example sends all three. The reviewer asked for the same set, with version `2026-10-21` and beta name `managed-agents-2026-04-01`.

**Archived credentials.** As drafted, the script would skip them, since the boolean query parameter `include_archived` is `false` when omitted. It has to be `true` for this task.

The approved version:

```bash
curl "https://aws-external-anthropic.$AWS_REGION.api.aws/v1/vaults/$VAULT_ID/credentials?include_archived=true" \
    -H 'anthropic-version: 2026-10-21' \
    -H 'anthropic-beta: managed-agents-2026-04-01' \
    --aws-sigv4 "aws:amz:$AWS_REGION:aws-external-anthropic" \
    --user "$AWS_ACCESS_KEY_ID:$AWS_SECRET_ACCESS_KEY" \
    -H "x-amz-security-token: $AWS_SESSION_TOKEN" \
    -H "anthropic-workspace-id: $ANTHROPIC_AWS_WORKSPACE_ID"
```